**EADDRINUSE in Claude Code's Chrome integration on Windows**

EADDRINUSE is the error that signals a named pipe conflict when Claude Code's Chrome integration runs on Windows. It occurs when another process is using the same named pipe. To resolve it, restart Claude Code, and close any other Claude Code sessions that might be using Chrome through the Claude in Chrome extension.